**Parent is off, but one linked organization still reports `enabled`**

*Disabled the Compliance API on our Claude Enterprise parent. Get Compliance Settings on the Admin API still shows `state.type` as `enabled` for one linked Claude Console org. Bug?*

Check whether that organization has Enterprise Frontier Safeguards. If it does, this is the expected result. A parent organization centralizes identity, SSO, and SCIM for its linked organizations, but turning off the parent's Compliance API leaves it on for linked Claude Console organizations with Enterprise Frontier Safeguards.

While the parent's Compliance API is off, such an organization can use only the Activity Feed, transparency log, Safety Cases and Safety Notices, and flagged message endpoints, and only with a credential restricted to that organization. Activities that belong to the parent, such as members' sign-ins and group changes, aren't recorded.